The nightly database dump has never failed at a regional newspaper, so its one systems administrator assumes that the scanned clippings uploaded to the archive-research agent are safe too. A disk swap is scheduled for next week.

The assumption is wrong for self-hosted Claude Managed Agents. With the Files API (in preview), the contents of each file live in the file store, the bucket or directory that the operator supplied when turning the feature on. A database backup does not include those contents, so restoring the dump alone would not bring the clippings back.

The server also does not encrypt what it puts in the store. Both jobs belong to the operator: back up the file store yourself, in addition to the database, and encrypt it yourself. On Docker Compose with a directory store, the thing to protect is the stack's `files` volume.